**I'm not a lawyer. Does that mean the brief-section-drafter skill refuses to draft anything until an attorney signs off?**

No, drafting itself doesn't require that. In this skill, part of the litigation-legal plugin in Anthropic's claude-for-legal repository, the gate attaches to filing the brief, which is the consequential act, and it runs at the filing step regardless of who triggers it. At that point Claude is told to read the `## Who's using this` heading in this file:

```
~/.claude/plugins/config/claude-for-legal/litigation-legal/CLAUDE.md
```

If the Role there is Non-lawyer, Claude asks whether you have reviewed the draft with an attorney. Without an explicit yes, it is not to treat the draft as filing-ready.